To see what a wedding-seating planner really sends to Claude, its developer began wrapping every call in hand-written print statements. The Anthropic TypeScript SDK can do that work itself at its most verbose log level:

```typescript
const client = new Anthropic({ logLevel: "debug" });
```

At `'debug'`, the SDK writes out HTTP requests and responses, covering headers and most bodies. The developer's next worry is whether the API key ends up in the output. The SDK redacts some authentication-related headers, with `x-api-key` and `authorization` as examples.

That redaction concerns those headers. Whatever sensitive data the app places in a request body, or receives in a response body, might still show up in the log. Three kinds of bodies are skipped: file uploads and downloads, error responses that the SDK retries, and streamed responses, apart from an event the SDK can't parse.